Used to `jq`, a developer at a vineyard-tour booking site plans to pull agent names from a listing by first stepping into the response's outer wrapper and then looping over the entries. She asks how to write that loop for Anthropic's `ant` CLI.

She doesn't need one. The `--transform` flag takes a GJSON path, a syntax for picking fields out of JSON, and on a list endpoint `ant` applies it to each item separately, not to the envelope around them. The path is written as if only one agent existed:

```sh
ant beta:agents list --transform name --format jsonl
```

This prints the `name` of every agent in Claude Managed Agents (beta). The exception is `--format raw`: with it, the path runs against the whole page, so a path written for a single item no longer matches the structure it is applied to.